**Q: I'm new to administering Claude Desktop. If I disable web fetch for a particular domain, does that cover only coding, or regular chats as well?**

It covers both. The managed setting `disabledBuiltinTools` accepts entries of the form `WebFetch(domain:…)`, which name a domain for Claude's built-in web fetch tool. Claude Desktop v20.24353.0 (2027-01-05) made these entries apply to web fetch in three places: chats, tasks, and Code sessions. On that version, one entry for a domain in `disabledBuiltinTools` therefore reaches a user who is chatting, a user who is running a task, and a user in a Code session.